The customer-inquiry-intake skill in the Claude for Manufacturing plugin tells Claude that, when an RFQ violates one of the plant's constraints, each violation must be reported specifically and never as a general fail. The skill contrasts two wordings to show why. "0.0005 in true position is below this plant's demonstrated capability on this process" is actionable, whereas "does not meet plant capability" is not.